**The facilitator guide in the Train the Trainer kit**

The facilitator guide is the piece of Claude Academy's AI Fluency for pK-12 Train the Trainer kit that supports the person leading the workshop. For every slide in the kit's deck, it lists the key points and the activity setup. Its purpose is to let a facilitator run the AI Fluency session for pK-12 educators with confidence.